Rafael wants people on an older Claude Code to receive version 1.4.0 of his translation plugin, because 2.0.0 doesn't support their version. He shipped 1.4.0 months ago and never marked that point in git.

Claude Code v2.1.323 or later can offer an earlier compatible release, and it finds that release through tags. For a marketplace entry with a `github`, `url`, `git-subdir`, or relative-path source, the author tags each release: set `version` in `plugin.json`, then create and push a tag in the repository that hosts the plugin.

Since 1.4.0 is a past release, Rafael checks out its commit first. Then he runs this from the plugin directory:

```bash
claude plugin tag --push
```

It creates a `{name}--v{version}` tag and sends it to `origin`. He repeats the command for every later release.